# Troubleshooting: a hook refused a tool call in Code Mode

**Applies to:** Claude Code sessions that use Code Mode, the experimental feature in which Claude writes JavaScript to make its tool calls, and that have a `PreToolUse` hook configured.

**Symptom:** Claude reports that a tool call was refused.

**First step:** Ask Claude for the error text. Two errors, `the hook did not finish` and `the hook failed`, share one meaning: your `PreToolUse` hook gave no decision about the call. Their causes and fixes differ.

## `the hook did not finish`

*Cause.* Either the hook timed out, or it is an agent hook that ended without reaching a decision.

*Scope.* The error isn't limited to calls made from JavaScript. After Claude has run code, you can also see it on tool calls made outside code.

*Fix.* Give the hook more time by raising its `timeout`. On a `command` or `http` hook, you can instead set this:

```json
"onFailure": "continue"
```

On v2.1.329 or later, that value sends the call on to permission checks when the hook times out. When an agent hook still produces the error, move its check into a `command` hook.

## `the hook failed`

*Cause.* The hook failed on a call that came from code. One example is a hook that couldn't start.

*Versions.* Claude Code versions before v2.1.329 show this error. A later version can show it after you turn off feature-flag fetching during a session.

*Fix.* Open the debug log, locate the hook's failure there, and correct whatever caused it.